**Weekly review checklist: which linked customers need action?**

Run through these questions for each customer of an app that uses Linked billing (Claude Platform OAuth, beta). A connection ties the customer's Claude organization to a user profile in yours, and it has a refresh token if the customer approved `offline_access`. "Relink" below means unlinking a **Linked** profile and then getting a new approval.

| What the review finds | Action |
| --- | --- |
| The profile reads **Unlinked**, and the customer wants to return | Send them to approve. There is no connection to end. |
| Active connection, no refresh token, new access token needed | Keep the link, and request approval with the same `scope`. |
| Active connection, no refresh token, access token leaked | Unlink first, then request approval. |
| Refresh token approaching its 1-year expiry | Relink. |
| Refresh token present, operator service account changed, customer's OAuth tokens in use | Relink. |
| Refresh returned `invalid_grant` | Investigate, then relink. |
| A failed refresh made you stop refreshing the customer | Investigate, then relink. |

Three notes go with the table.

For a returning **Unlinked** customer, reuse the existing user profile. Creating a fresh one would split their usage history.

The leak row differs from the row above it because a repeat approval does not revoke an access token that is already out.

"Investigate" means ruling out two things before any relink: a suspension, and a cause on your own side.